**Discovering which organizations a key covers**

To see all the organizations that a Compliance Access Key can reach, oldest first, send a GET request to `https://api.anthropic.com/v1/compliance/organizations` with the key in `x-api-key` and the header `anthropic-version: 2026-10-21`. A one-record result looks like this:

```json
{
  "data": [
    {
      "uuid": "91012d09-e48b-438e-a489-1bebfd8fa6f9",
      "name": "Acme Engineering",
      "created_at": "2025-06-01T10:00:00Z",
      "organization_type": "claude_enterprise"
    }
  ],
  "has_more": false,
  "next_page": null
}
```

This is the List organizations endpoint of the Claude Compliance API, which orders records by ascending `created_at`.